At a marketing agency, Gabriel administers an assistant wired to hundreds of tools. Staff complain that it sometimes grabs an unrelated one, and he also sees heavy token use. He suspects the long list shown to the model at the start of each chat is behind both.

The three-layer progressive discovery pattern for Model Context Protocol (MCP) hosts speaks to both concerns. The model searches a catalog of tool names and brief descriptions with `search_tools`, inspects one full definition with `get_tool_details`, and then executes the tool. This reduces token usage dramatically, because only the needed definitions are loaded. It can also improve tool selection accuracy, since the model focuses on a few relevant tools rather than scanning hundreds of irrelevant ones. Gabriel should tell staff that better selection is a possible gain, not a guaranteed one.